`client.organization.retrieve()` is the Python SDK method for the Claude Admin API's organization info endpoint, `/v1/organizations/me`. It takes no organization ID, and the result describes the organization that the calling credential belongs to.

```python
client = anthropic.Anthropic()

organization = client.organization.retrieve()

print(f"id: {organization.id}")
print(f"name: {organization.name}")
```

The JSON response holds three fields: `id`, `type` (with the value `"organization"`), and `name`.